**Q: Vendor gave me an SSE endpoint and a bearer token for their MCP server. Python Agent SDK config?**

In the Python Claude Agent SDK, set `"type"` to `"sse"`, add the endpoint as `"url"`, and send the token in `"headers"`:

```python
options = ClaudeAgentOptions(
    mcp_servers={
        "remote-api": {
            "type": "sse",
            "url": "https://api.example.com/mcp/sse",
            "headers": {"Authorization": f"Bearer {os.environ['API_TOKEN']}"},
        }
    },
    allowed_tools=["mcp__remote-api__*"],
)
```

Here `remote-api` is the name the server is registered under, and the wildcard entry `mcp__remote-api__*` auto-approves all of that server's tools. The token is read from the `API_TOKEN` environment variable. If you later port this to TypeScript, the fields remain `type`, `url` and `headers`, nested under `mcpServers`.